**Our Owner is on leave and Security Center is disabled**

*I have Can manage on the claude.ai Security posture page, so I figured I could re-enable it myself. All I get is a notice about asking an organization owner, and ours is away. Are we stuck?*

Probably not, although you can't do it yourself. **Can manage** and **Can view** both come from the **Security posture** row of a custom role, and a member whose only access comes from that row gets no **Turn on** button while the page is off, just the notice you saw.

The notice's wording is narrower than the rule. Besides an **Owner**, a **Primary owner** can turn the page on, and so can a member whose custom role has **Owner access**. Any of them will see the **Turn on** button.